# From model turns to loops: a short lesson on programmatic tool calling

In ordinary tool use on the Claude API, each tool call is a round trip through the model. Programmatic tool calling moves that work into code. It needs the code execution tool at version `code_execution_20260120` or later and a supported model such as Claude Sonnet 5.5. Claude Haiku 4.5 accepts those tool versions but does not support the feature.

Take a library assistant that must check which of 30 requested titles are on the shelf and suggest a branch transfer for the missing ones. Its tools appear to Claude Sonnet 5.5 as callable Python functions. Claude is trained on large amounts of code, so this presentation draws on an existing strength. The 30 availability checks become a loop, the test for a missing title becomes a conditional, and the transfer lookup becomes a call chained onto the previous result. All of it is ordinary Python control flow standing in for a series of model round trips.

The latency gain has one cause: between tool calls inside a single code execution, the model is not re-sampled. That is also the reason to batch similar operations. When possible, the 30 checks belong in one code execution, not in several.

If the patron then asks a follow-up about the same list, send the related request to the same container, the sandbox where Claude's code runs. Reusing the container maintains state across related requests. To verify that reuse is happening as intended, monitor the container IDs across those requests.